Sending user profile IDs from an SDK to Claude Models on Google Cloud (Google managed) calls for the latest version of that platform's SDK client. What you write to create it depends on the language. Go code uses `vertex.WithGoogleAuth()`, Rust code uses `vertex::Client`, Java code uses `VertexBackend`, Ruby code uses `Anthropic::VertexClient`, PHP code uses `Anthropic\Vertex\Client`, and C# code uses `AnthropicVertexClient`. Outside those six languages, the name is `AnthropicVertex`.